**Q: My associate says the executive summary in a datapack-builder workbook is capped at one page. Is she right, and is there anything else about layout of the tabs?**

She is right. Anthropic's datapack-builder skill, found in the investment-banking plugin of the financial-services GitHub repository, has a final delivery checklist to complete before a data pack is delivered. Its structure items say the executive summary must be concise and fit on one page.

Two other structure items concern the tabs of the Excel workbook. All required tabs must be present and in logical sequence, and each tab must have a clear header and title.